The `bash` tool falls outside the path guardrail of `AgentToolContext`, the SDK helper that sets up tools in a Claude Managed Agents self-hosted sandbox (an environment where tool execution runs on your own infrastructure). The helper's two directory lists, `allowed_roots` and `read_only_roots`, have no effect on shell commands. Confinement covers exactly five file tools: `read`, `write`, `edit`, `glob` and `grep`. Those five are kept to the working directory plus `allowed_roots`, and `write` and `edit` also refuse paths under `read_only_roots`.